**Glossary: Terms from DXC's Work with Claude in Insurance**

These entries explain terms used in Anthropic's customer story about DXC Technology, a company whose platforms serve insurance carriers, brokers and third-party administrators. Quotations come from Bill Pieroni, DXC's Global AI, Strategy & Growth Executive.

**Smart App.** At DXC, a Smart App is a purpose-built agent that handles a single insurance job. DXC built one on Claude for a workers' compensation calculation.

**First notice of loss.** This is the point at which an accident is reported. It serves as an example of the kind of single job that a DXC Smart App performs.

**Pre-injury average weekly earnings.** In workers' compensation, this number determines what an injured worker receives while recovering. It is an average of 52 weeks of gross earnings. The use case centered on it is described as DXC's clearest example of advancing AI with Claude.

**Autonomous decision.** Pieroni uses the term for a decision that "no one touches, no one thinks about." He put the current share in the insurance industry at about 1% and said his vision is for it to go to 50%.

**"Living code."** The phrase names what Pieroni imagines insurance regulation becoming: something that updates itself as the rules change, so that friction is removed at its origin. It describes a vision of the future and is not presented as a capability that exists today.